**I'm designing the user table for an app with Claude login. `subject_types_supported` shows two values, so should I handle both kinds of `sub`?**

You only need to plan for one. An app that uses signing in with Claude, which is in beta, always receives a pairwise `sub`.

The confusion is understandable, since the `subject_types_supported` field of the discovery document lists both `public` and `pairwise`. The presence of `public` in that field doesn't change what your app gets: the `sub` delivered to it is pairwise every time. A code path for a public subject identifier would never run, so you can leave it out of the design.